When a flow in a Claude app can be run safely and reproducibly, its eval has no reason to replace the tools with stubs. The test inputs should go through the same function, endpoint or script that handles user input, and grading should look at what actually resulted. The default, whenever possible, is measuring real outcomes through the app's real entry point.